**I'm new to these reports. One of our machines is grey on the floor view and says "OEE N/A", but it still shows availability. What does that mean?**

It means the machine has a row in the report's figures block, but its OEE (overall equipment effectiveness) value is missing. The floor layout contract in the claude-for-manufacturing plugin tells `daily-production-report` how to draw this case: the machine is grey, it is labelled "OEE N/A", its availability is shown, and the reason is listed. Look for that listed reason to see why OEE is absent. The label differs from "No data", which is also grey but marks a machine with no figures-block row at all.